**Running code before a message is sent and after a turn ends**

A developer who wants to add context to a conversation, or write an audit log entry, needs the moment just before a user's message reaches the model. The Claude Agent SDK exposes that moment to hooks, the functions it calls on lifecycle events, as `UserPromptSubmit`. Cleanup work and metrics collection fit a different moment, the completion of the agent's turn, and the hook event for that point is `Stop`.